**Q: Our lab was on the discounted Team plan well before August 2026. Do we need to reapply to get the new Claude Team plan for scientists pricing?**

No action is needed. Workspaces that were already on the discounted Team plan before August 27, 2026 move automatically to the new pricing for billing charges after August 27, 2026. Seats you add after that date are billed at the new pricing too, and your workspace admin gets an email with the details.

The automatic move doesn't cover applying the discount to a standard Team plan for the first time. In that case, you first complete the application flow to verify your eligibility, then apply the discounted pricing to a plan you manage in Settings > Account under Program verifications.